**Q: The capability check said `between_tools` was supported, yet the Claude API refused my request. Is the flag wrong?**

Probably not, because the flag covers less than the whole request. In the Claude Models API, `thinking.types.between_tools` inside a model's `capabilities` object reports whether the model accepts the setting that turns off up-front thinking:

```
thinking: {type: "between_tools"}
```

When `supported` is `false`, the model rejects `"between_tools"` with a 400 error. When it's `true`, the model accepts the setting, but the API can still reject a particular request for a different reason. One such reason is an effort level that the model doesn't allow together with `"between_tools"`, so the effort value in your request is worth checking first.